Harvest week is hectic at a vineyard, so its picking-schedule tool asks for deeper reasoning during those days only. The agent, on Claude Managed Agents, is saved with its model requests tied to the United States:

```json
{"id": "claude-opus-5-6", "inference_geo": "us"}
```

For harvest sessions the developer passes a `model` override at session creation containing just `id` and `"effort": "high"`, expecting the location to be inherited.

It isn't. An override replaces the agent's whole `model` object, so leaving out `inference_geo`, the geography pin, clears that pin for the session. With no pin, each model request follows the workspace's default inference geo at the time it is served.

An `inference_geo` written inside the override is applied, so the fix is to repeat it:

```json
{"id": "claude-opus-5-6", "effort": "high", "inference_geo": "us"}
```

The clearing affects only that session, not the saved agent.